**Q: From the name, I take `zoom_events_attendee_actions` to be about things attendees do themselves during a Zoom event. Correct?**

The description points elsewhere. In the classic OAuth scopes reference of the Zoom plugin for Claude (anthropics/knowledge-work-plugins), these Zoom Events scopes concern attendee actions performed by the host for an event or session. `zoom_events_attendee_actions:read` is described as "View attendee actions performed by host for an event/session" and covers List event attendee actions and List session attendee actions. `zoom_events_attendee_actions:write` views and manages them, with Update event attendee actions and Update session attendee actions as its APIs. Both the read and write scopes have an `:admin` variant with the same API list.